**How many tries Claude Code gives schema-validated output**

Five attempts, meaning one initial try and four retries, is what Claude Code permits by default when a response doesn't validate against `--json-schema` in a non-interactive `-p` run. If none of them yields valid output, the run fails. An identical limit covers workflow subagents whose structured output doesn't pass validation. To allow more or fewer, set `MAX_STRUCTURED_OUTPUT_RETRIES`; despite the word "retries" in its name, the number includes the first attempt.